**`action` sent alone can't flip a Claude Tag entry**

`action` can be switched from allow to block, or from block to allow, only when `ports`, `methods`, and `path_patterns` appear in the same update. Applied to an allow entry in a Bundle, this Python call returns `400` with no error code, because those three `match` fields are missing:

```python
import anthropic

client = anthropic.Anthropic()

client.beta.organization.claude_tag.bundles.domains.update(
    "apr_01Tk7mWb4XcQ9dF2yLs8Vn3e",
    bundle_id="capp_011CZkZjLP1cWxj5EtMmdgbq",
    action={"type": "block"},
)
```

The rule belongs to the Claude Tag API, which is in beta and open to Claude Enterprise organizations only.